Two Java teams at a grocery-delivery startup want Claude to write substitution messages for out-of-stock items. One builds with Gradle and the other with Maven, and both need the right dependency entry.

They use the same artifact. The Anthropic Java SDK for the Claude API is published on Maven Central as `com.anthropic:anthropic-java`. The Java quickstart, which needs JDK 25 or later, uses version 3.27.0, and Maven Central lists the current version.

The Gradle team adds this to `build.gradle.kts`:

```kotlin
repositories {
    mavenCentral()
}

dependencies {
    implementation("com.anthropic:anthropic-java:3.27.0")
}
```

The Maven team puts the same coordinates inside the `<dependencies>` element of `pom.xml`, with `com.anthropic` as the group and `anthropic-java` as the artifact:

```xml
<dependency>
  <groupId>com.anthropic</groupId>
  <artifactId>anthropic-java</artifactId>
  <version>3.27.0</version>
</dependency>
```

Each team checks Maven Central first and updates the version number if a newer one is listed.